**`zoom_size()` in the Claude Cookbook zoom tool**

`zoom_size(width, height)` returns the upscale target for a cropped region in the Claude Cookbook's Python zoom tool. It multiplies both dimensions by 10,000 and passes them to `resized_size()`, the function that searches for the largest aspect-preserving size within the model's edge and visual-token limits whenever its input is too big. Since the inflated size lies far beyond those limits, the search descends to the biggest size that fits.

```python
def zoom_size(width: int, height: int) -> tuple[int, int]:
    return resized_size(width * 10_000, height * 10_000)
```